**Q: Can someone give me the short version of what happens to my text after I send it to an LLM such as Claude?**

Your text becomes a series of tokens, and the tokens become embeddings. A token is a chunk of text with a numerical ID. An embedding is a list of numbers that scores the token along thousands of dimensions, so that tokens with similar meanings land near each other. Here is an illustrative example for a short input:

```
text:        "Hi"
token:       [ 13347 ]
embedding:   [ 0.12, -0.48, 0.91, …, 0.07 ]
```

The ID only marks a position in the vocabulary, the set of token IDs the tokenizer can produce. The information captured in the embeddings plays a large part in how the model makes sense of its inputs and picks its outputs.